The NetworkPolicy in the Helm chart for a Claude Enterprise MCP tunnel blocks all ingress to the tunnel's pods, but only on a cluster whose network plugin enforces it. Check that your plugin does. The check matters because the tunnel's proxy performs no authentication of its caller: a process that is able to reach the proxy is able to reach your MCP servers too.